`POST /rest/api/v1/getdocuments` is the Glean Client REST API endpoint that returns full document details by document ID. The enterprise-search skill in Anthropic's claude-tag-plugins repository gives this example in its API reference:

```bash
curl -sS "${GLEAN_BASE_URL}/rest/api/v1/getdocuments" \
  -H "Authorization: Bearer ${GLEAN_API_TOKEN}" \
  -H "Content-Type: application/json" \
  -d '{"documentSpecs": [{"id": "12345"}], "includeFields": ["DOCUMENT_CONTENT"]}' \
 | jq -r '.documents["12345"] |
      if .error then "ERROR: \(.error)"
      else .content.fullTextList | join("\n")
      end'
```

The body names the document by ID and asks for its full text with `DOCUMENT_CONTENT`. The jq filter picks the entry under that ID, prints `ERROR:` and the message when `.error` is set, and otherwise joins the text segments with newlines.